**Sending one message to every Zoom breakout room**

Reaching all breakout rooms at once with a single text is a job for the Admin role in the Zoom Windows Meeting SDK, the role that manages running rooms. An app holding an `IBOAdmin` pointer passes the text to one method and reads back a bool to learn whether the call succeeded. As shown in the Zoom plugin example from anthropics/knowledge-work-plugins, that method is `BroadcastMessage`.

```cpp
bool success = admin->BroadcastMessage(message);
```